# Questions and answers: repositories and branches in Claude Code cloud sessions

A Claude Code cloud session runs Claude Code on cloud infrastructure. It is available on Pro, Max, Ultra, and Team plans, and for Enterprise users with a seat that includes Claude Code. The answers below assume that GitHub is connected and a cloud environment has been created.

**Where do I choose the repository?**
Use the repository selector under the input box, either at claude.ai/code or in the Code tab of the Claude mobile app.

**My input box at claude.ai/code sits in the middle of the window. Where is the list?**
Open the folder menu, which is the first control beneath the box, and go to the **Repositories** submenu.

**Can one session span several repositories?**
Yes. Add multiple repositories and Claude works across them in that session.

**Must Claude begin on the default branch?**
No. At claude.ai/code, the control that follows the repository selector lets you switch to a feature branch.

**Can I start with no repository at all?**
At claude.ai/code you can. Pick the **No repository** or **Start from scratch** option in the repository selector.

**What happens once I submit a task?**
Claude clones the repositories you selected, runs your setup script if you configured one, and starts working.

**Do tasks have to run one after another?**
They don't. Every task receives a separate session and a separate branch, so a new task can start while an earlier one is still running.